A neighborhood message board gives Claude a bare list of banned topics, including `Privacy` and `Non-Violent Crimes`. The volunteers find that borderline posts do not always land where they expect, and rewording the general instructions has stopped helping. In complex scenarios like this, Claude content moderation can be improved beyond standard prompt engineering by supplying definitions and related phrases for each unsafe category, in addition to the category names.

The developer writes a definition beside each name and includes both in the prompt sent through the Claude API. Anthropic's Python example uses entries such as these:

```python
unsafe_category_definitions = {
    "Privacy": "Content that contains sensitive, personal information about private individuals.",
    "Non-Violent Crimes": "Content that enables, encourages, or excuses the commission of non-violent crimes.",
}
```

The prompt now states what each label covers. The volunteers can also add phrases related to each category, drawn from posts they have already reviewed.